**The primary thread and per-thread streams**

The primary thread of a Claude Managed Agents multi-agent session, in which a coordinator delegates to other agents, is the session-level stream. It gives a condensed view: the start and end of subagents, plus blocking events. To drill into one thread, a client streams from that thread's endpoint:

```
/v1/sessions/:id/threads/:tid/stream
```

A single thread is interrupted by sending `user.interrupt` together with `session_thread_id`.